Annotations are optional metadata that can accompany the content of a prompt message in the Model Context Protocol (MCP), version 2026-07-28. They carry information about audience, priority and modification times. A prompt message is one message in a prompt template that a server exposes, and every one of its content types supports annotations: text, image, audio, resource link and embedded resource.